**Why a Wolfram Alpha question takes two Claude responses**

Answering a question through a custom Wolfram Alpha tool took Claude two responses in the Claude Cookbook recipe dated April 3, 2024, which is written for the Python `anthropic` SDK with `claude-haiku-5-5` as the configured model. Claude first asked for a lookup, the Python code sent the query to the Wolfram Alpha LLM API, and Claude then wrote its answer from the returned text. The stop reason tells the two apart. The response asking to run `wolfram_alpha` is marked `tool_use`, and the response holding the finished answer is marked `end_turn`. The square root and Earth–Mars questions both followed this sequence.